Market cap, EV (enterprise value) and stock price appear at the top of a company tear sheet as inline label-and-value pairs, with no grid lines around them. The reason is a rule that bordered tables belong to financial data alone, so the header block may not use one. That rule comes from the tear-sheet skill of the partner-built S&P Global plugin, hosted in the anthropics/financial-services GitHub repository.